**Our bill is growing and a few endpoints need to respond fast. When is it reasonable to drop Claude Opus 4.8 below `high` effort?**

The two lower levels of the effort parameter, which trades intelligence against token spend, serve different needs on Claude Opus 4.8.

Choose `medium` for cost-sensitive use cases where you need to cut token usage and can accept giving up some intelligence in return.

Keep `low` for short, scoped tasks and for latency-sensitive workloads that aren't intelligence-sensitive. Your fast endpoints are candidates for it only if they don't depend heavily on the model's intelligence.

Most intelligence-sensitive use cases should stay at `high` or above on this model.